Putting a new environment on an Eksplane cluster that already exists means copying a configuration, filling it in, assigning separate state keys, and running a check and a preview. The possible environments are dev, staging, demo, test, sandbox, prod and `<name>-recovery`. In the Eksplane plugin from the Claude marketplace, the skill that does this work is `add-environment`.